A spreadsheet at a ferry operator lists the running deployments of its MCP tunnel in Claude Enterprise, one row per cluster or host. An Owner is about to match it against **Certificates** on the tunnel's page after a setup token was revoked.

One row per machine misses installs. The comparison needs the certificate authority (CA) fingerprint of each install of the tunnel, including those that are stopped and those that share a cluster or host with another. Each Helm install is printed with its own name and cluster context. Each Docker Compose install is printed from its own deployment directory.

Two results shouldn't cause alarm. A host that was added later uses the CA of its first host, so it contributes no separate fingerprint. The CA of the operator's forward proxy isn't expected to appear among the fingerprints either.